`extract_result` is a Python helper in the Claude Cookbook guide "Summarization with Claude" (August 7, 2024). It takes one cell of `data/results.csv`, the saved output of the Promptfoo evaluation toolkit, and returns a pair: the label `PASS` or `FAIL` and the numeric score as a float. A cell that does not fit the regular expression yields `"UNKNOWN", 0.0`.

```python
import re

def extract_result(text):
    match = re.search(r"\[(PASS|FAIL)\]\s*\((\d+\.\d+)\)", str(text))
    if match:
        return match.group(1), float(match.group(2))
    return "UNKNOWN", 0.0
```